To have Claude Code deliver event data to a web service instead of a shell command, the data has to travel as a network request. Claude Code can POST a hook's JSON input, labeled `Content-Type: application/json`, to an endpoint and read a response body written in the same JSON output format as command hooks. The handler that works this way is the HTTP hook: set `"type": "http"` and put the destination in `url`, which is required. One thing does not carry over from command hooks: errors are handled differently.